The booking assistant for a chain of veterinary clinics started with four tools. Appointments, vaccine reminders, boarding, grooming, prescription refills and pet food orders have since added many more. To cope, the developer wrote a keyword matcher that guesses which tools to attach to each Claude API request. It breaks whenever an owner writes "my dog's pills ran out" without the word "refill".

Claude Platform has a feature for this job: the tool search tool. Its purpose is to discover tools and load them on demand, which is what the keyword matcher was trying to imitate. The name invites confusion with the web search tool, but the two look for different things. Web search looks across the web and cites results, while tool search finds and loads tools.